**Which grader verdict means "not done yet" in Claude Managed Agents?**

`needs_revision`. An outcome in Managed Agents (beta) runs an iterate, grade, revise loop against the rubric you supplied in `user.define_outcome`. Each grading round closes with a `span.outcome_evaluation_end` event, and when that event has `result: "needs_revision"`, the agent begins another iteration. The grader's per-criterion gaps are fed back to the agent, so a "keep going" message from you is unnecessary.

The other four results (`satisfied`, `max_iterations_reached`, `failed` and `interrupted`) are terminal for the outcome. A Python check over an event held as a dict can be this small:

```python
def loop_continues(event: dict) -> bool:
    return (event["type"] == "span.outcome_evaluation_end"
            and event["result"] == "needs_revision")
```